**We own a single Admin API key, yet its traffic seems split across two actor types in the Compliance API Activity Feed. Is that a bug?**

No, the actor type follows what the key was used for. When an organization admin uses an Admin API key (`sk-ant-admin01-...`) to manage users, invites, workspaces, or API keys, the activity has `actor.type` set to `admin_api_key_actor` and identifies the key in `admin_api_key_id`. When that same kind of key calls the Compliance API, the activity is an `api_actor`, and the identifier is in `api_key_id`.

`api_actor` covers more than Admin API keys. Compliance API calls made with a Compliance Access Key produce it too, as do Claude API requests made with a customer-issued API key. To follow an Admin API key's activity, look at both actor types.